Context editing has its own item on the Claude Opus 5.6 migration checklist for Messages API code. If your agent uses context editing, check that the agent saves its tool results. The item covers nine starting models: Claude Opus 5.5, Claude Opus 5, Claude Opus 4.8, Claude Opus 4.7, Claude Opus 4.6, Claude Opus 4.5, Claude Opus 4.1, Claude Sonnet 5.5 and Claude Sonnet 5. It isn't listed for a move from Claude Sonnet 5.6.